The leftover copies in `~/.claude/remote/srv/` and `~/.claude/remote/ccd-cli/` are programs that Claude Desktop put on an SSH host for remote sessions before `sshHostProgramsPreinstalled`, the key for using preinstalled programs, was turned on. Remove them only when two things are true: every device that connects to that host has the key on, and no work still runs from the copies. At that point each SSH user removes their own copies, and they aren't deleted as root.